Outbound traffic at a mining-equipment dealer passes through a gateway that allows only listed URL paths. The network engineer asks the developer of a Claude add-on management tool for the shortest list that covers everything.

Two path prefixes are enough for the Plugins API, which is available to Claude Enterprise organizations only. It has 18 endpoints across five resources:

| Resource | Endpoints | Prefix |
| --- | --- | --- |
| Plugins | 5 | `/v1/organizations/plugins` |
| Plugin versions | 4 | `/v1/organizations/plugins` |
| Installation settings | 3 | `/v1/organizations/plugins` |
| Shares | 1 | `/v1/organizations/plugins` |
| Plugin marketplaces | 5 | `/v1/organizations/plugin_marketplaces` |

Versions, installation settings (who can use an organization-owned plugin) and shares (who a member shared their own plugin with) are nested below `/v1/organizations/plugins/{plugin_id}`. Marketplaces have a separate prefix and need their own gateway rule. The endpoints use `GET`, `POST` and `DELETE`.